**I published a connector-backed artifact from Claude Code and a few sections are blank even for me, though my connector is hooked up. I assumed empty sections were always the viewer's problem?**

Not always. If the artifact page calls tool names that its MCP connector doesn't expose, the affected sections stay empty for everyone, the publisher included.

One way this happens involves a gateway-style connector, which exposes only a few tools of its own while individual tools sit behind it. A page that names those individual tools is calling names the connector doesn't offer.

The remedy is to ask Claude to fix the tool names the page calls and publish it again. Connector calls from artifacts need Claude Code v2.1.209 or later on a Pro, Max, Ultra, Team, or Enterprise plan.